An equity analyst preparing a company note needs today's quote, several years of price history, the latest financial statements, what other analysts forecast, and some economic background. He wants his AI agent to find and retrieve these items itself.

The viaNexus vAST MCP (Model Context Protocol) server, listed in the Claude marketplace, lets agents search and fetch from two groups of data. NexusCore is the bundled reference data, and NexusEdge is the set of premium partner datasets. Agents can query real-time quotes, historical stock prices, corporate events (dividends, splits, spinoffs and IPOs), financial statements, analyst forecasts, news and EIU global macroeconomic indicators. Every item on the analyst's list falls within that coverage. The server's tools include `search` and `fetch`, and his agent can reach only the datasets that his viaNexus subscription authorizes.